"Anthropic managed" and "Google managed" are the two forms of Claude Models on Google Cloud, and each label tells you who the data processor is. With Claude Models on Google Cloud (Anthropic managed), Anthropic processes the data, and zero data retention (ZDR, meaning Legacy ZDR) is available on request. With Claude Models on Google Cloud (Google managed), Google processes the data as the cloud provider, so the equivalent controls are found in that platform's data retention and compliance policies.